It is the last week of the quarter, and a sales director wants to know which deals are still open, what they are worth, and which products sit inside each one.

Two Salesforce objects answer this, according to the API reference in the salesforce plugin's salesforce-api skill (anthropics/claude-tag-plugins). The deal itself is an `Opportunity`, whose common fields are `Name`, `Amount`, `StageName`, `CloseDate`, `Probability`, `Type`, `LeadSource`, `AccountId`, `OwnerId`, `IsClosed`, `IsWon` and `ForecastCategory`. The product lines are `OpportunityLineItem` records, with `OpportunityId`, `Product2Id`, `PricebookEntryId`, `Quantity`, `UnitPrice` and `TotalPrice`.

One query in SOQL, Salesforce's query language, covers each object:

```
SELECT Id, Name, Amount, StageName, CloseDate, ForecastCategory
FROM Opportunity
WHERE IsClosed=false
```

```
SELECT OpportunityId, Product2Id, Quantity, UnitPrice, TotalPrice
FROM OpportunityLineItem
```

Matching each line's `OpportunityId` against the deal's `Id` groups the products by deal.